**Shipping skills with the code they belong to**

If you want Claude to have certain skills whenever it works on a particular codebase from Slack, keep them inside the GitHub repository. Every Claude Tag session that clones the repository loads them along with it and can put them to use. The location Claude reads them from is the repository's `.claude/skills/` folder.